**I've been building agents on the Claude API for a while. Individual calls are fine, but whole tasks drag. What should I change in the loop itself?**

Look at agent loop efficiency, one of the latency levers in the Claude Cookbook notebook "Latency Optimization on the Claude API." It names three changes.

First, compact in the background, so that no turn has to wait on compaction. Second, hand independent work to subagents. Third, make fewer round trips between your code and the API.

These changes act on how the agent loop is structured, separately from your choice of model, effort, or prompt length. The notebook measures levers like these against an eval with a quality bar, which lets you confirm that the faster loop still behaves the way you want.